**Briefing: Versions, Wrappers and Releases for Zoom Video SDK on iOS**

*For teams about to release or update a Zoom Video SDK iOS integration. The guidance comes from the Video SDK iOS runbook in the partner-built Zoom plugin, published in Anthropic's knowledge-work-plugins GitHub repository.*

**Names can change between versions.** According to the runbook, SDK and API names can drift by version. Current names should be validated against the docs or raw docs before release.

**Compatibility is checked again before each update.** The runbook's step on cleanup and upgrade posture advises re-checking SDK version compatibility before deployment updates. The same step covers teardown: leave or end the session, release helper/client resources, and remove listeners so that a rejoin does not bring duplicate callbacks.

**The integration surface is the opening check.** The runbook begins by confirming that the app is a Video SDK custom session flow for iOS, not Meeting SDK, and that session events rather than meeting semantics drive its UI and state. Wrapper platforms carry an extra requirement there, namely JS/native bridge synchronization checks, which concern the link between the JavaScript and native layers.

**Trouble after an update has a named suspect.** The runbook's fast decision tree, which maps symptoms to causes, attributes inconsistent behavior after an update to a wrapper/native SDK version mismatch. Its other two branches point elsewhere. Stuck media state suggests a listener binding/order issue or a permission/device problem. A join that fails immediately suggests that the token is invalid or expired, or that there is a session field mismatch.